A team planning a complex agent that runs for a long stretch may not want to write its tool loop or store its history. On Claude Platform, Anthropic can run that loop, along with multiagent orchestration, while sessions hold the history and files. The team can use an Anthropic-hosted Linux container as the sandbox or host a sandbox itself. The prebuilt harness on managed infrastructure that offers all this, in place of a hand-built loop on the Messages API, is Claude Managed Agents.